**Doesn't the Anthropic SDK load my Idira SWA token only once? I assumed I'd have to rebuild the client whenever spiffe-helper rotates the file.**

That assumption is mistaken, and you can keep the same client. Under Workload Identity Federation with Idira Secure Workload Access (SWA), the SDK goes back to the file named in `ANTHROPIC_IDENTITY_TOKEN_FILE` every time it needs a new Anthropic access token. spiffe-helper replaces the JWT-SVID (the workload's short-lived identity token) in that file before it expires, so the reread picks up the current one.

The in-memory alternative follows the same schedule. If you give the SDK a token provider, meaning a function that fetches the JWT-SVID from the SWA Agent, the SDK calls that function whenever a new access token is needed.